**Q: If I delete our SSO connection, I assume people who are already logged in to Claude just keep working and never notice. Correct?**

They will notice. Deleting the single sign-on (SSO) connection of a Team plan, Enterprise plan or Claude Console organization signs out everyone whose email address is on one of the organization's verified domains, meaning the company email domains that you proved you own during SSO setup. To get back in, those users sign in with an email login link.

Turn off **Require SSO for Claude** and **Require SSO for Console** before deleting, since people can otherwise be blocked from signing in until the change takes effect. The deletion itself can't be reversed.